**Allowed websites in the Claude Tag Snowflake connect form**

**Allowed websites** is the field in the Claude Tag Snowflake connect form that holds the Snowflake account's host. It displays `*.snowflakecomputing.com`, but that text is only a hint. A wildcard under `snowflakecomputing.com` can't be saved. The admin has to enter the account's specific host, such as `yourorg-youraccount.snowflakecomputing.com`, and then click **Connect** to save the connector.